Adding `cache_control` to a Claude request on `/v1/messages` uses a feature whose data handling includes eligibility for HIPAA readiness. That endpoint is the applicable one for the status, which reads Eligible. The feature in question, which cuts processing time and cost by resuming from a repeated prompt prefix, is prompt caching on Claude Platform.